A wedding photographer wants help with her website at two different stages. First she needs a site to exist at all, and later she expects to keep adjusting it once it is online. She asks whether a single add-on for Claude covers both jobs.

The B12 plugin, listed in the Claude marketplace on claude.com, includes two skills that match those stages. Website Generator, identified as `website-generator`, creates a B12 website from a brief description. B12 Website Editor, identified as `b12-website-editor`, edits a live B12 website using Claude's browser access in Claude Cowork.

To get the plugin, she opens its listing at https://claude.com/marketplace/plugins/b12 and selects "Add to Claude". The first skill handles the creation of her site, and the second handles changes once the site is live.